**A teammate wants to revert last week's values change on our tunnel chart. Any trap?** *We replaced a leaked connect token on our Claude Enterprise MCP tunnel (Helm) a few days ago.*

Yes, look at `tunnel.connectTokenSecret` first. That Helm value names the Kubernetes Secret holding the tunnel's connect token, and you switched it to a new Secret when you replaced the leaked token. Two moves are off limits from then on: setting the old name again, and rolling back to a revision that names the old Secret. The reason is the same for both, since that Secret holds the leaked token. Whatever else gets reverted, the value has to keep the new Secret's name. The replacement procedure ends by deleting the old Secret once the pods read only the new one, so confirm that this happened too.